**Which Claude 3 model suited sales forecasting and targeted marketing**

High-throughput work such as targeted marketing or sales forecasting calls for a model that weighs speed against intelligence. Among the Claude 3 models, the one that struck this balance best was Claude 3 Sonnet, not Claude 3 Haiku. That answer was the reference in the evaluation set of the Claude Cookbook RAG (retrieval augmented generation) guide, published July 2, 2024, and it applies to the Claude 3 lineup of that time.